**Q: We've ended up with the same company entered twice in HubSpot. Is there an API call to combine the two entries, or do I have to copy fields over by hand?**

HubSpot's CRM API has a merge endpoint. The endpoint reference of the hubspot-api skill, in Anthropic's claude-tag-plugins repository, lists `POST /crm/v3/objects/{type}/merge` for merging two records. Its body has two fields, `primaryObjectId` and `objectIdToMerge`. The call belongs to the v3 object endpoints, which share one shape across object types, so the same pattern serves `companies`, `contacts` and the others. For the duplicate companies, the request is:

```
POST /crm/v3/objects/companies/merge
body: {"primaryObjectId","objectIdToMerge"}
```